The ib-check-deck skill, an investment banking presentation checker in the Pitch Agent plugin of Anthropic's anthropics/financial-services repository, states in its description when it applies. It is meant for any request to review, check, QC (quality-check), proof or do a final pass on a deck, a pitch or client materials. The description also lists sample phrasings that count: "check my numbers", "reconcile figures across slides", "is this client-ready" and "what am I missing before I send this out".